An audit script at a fitness-coaching company raises an "uncapped" alert for a new workspace because a model it uses doesn't appear in the workspace's list of limits. The alert is a misreading of Claude's Rate Limits API. The workspace list endpoint returns only overrides by default, so an absent group has no override and inherits the organization-level limit. The inherited numbers come from the organization endpoint or from this Python call, made with an Admin API key:

```python
client = anthropic.Anthropic()

rate_limits = client.organization.workspaces.rate_limits.list(
    "wrkspc_01JwQvzr7rXLA5AGx3HKfFUJ",
    include_inherited=True,
)
```

With `include_inherited=true`, absence means something narrower. A group is then left out only when it doesn't apply to the workspace or when the organization has no limit set for it.